**We do simple classification in Go and want Claude Opus 5.6 to skip its reasoning. `OfDisabled` gave me a 400. Would it be accepted at a lower effort, or with a tiny token budget?**

Neither route works. On Claude Opus 5.6, Claude Sonnet 5.6 and Claude Opus 5.5, thinking (Claude's internal reasoning) is always on and can't be disabled. The Anthropic Go SDK's `OfDisabled` variant of `ThinkingConfigParamUnion` returns a 400 at every effort level on these models. The token-budget helper `ThinkingConfigParamOfEnabled` returns a 400 as well.

Remove the disable setting and leave `Thinking` unset in `MessageNewParams`. Then control thinking depth with `Effort` under `OutputConfig`. Lowering `Effort` takes the place of disabling on these three models, and their default is `medium`.